User profiles (`/v1/user_profiles`) on the Claude API are metadata about your end customers and don't contain prompts or outputs. They are eligible for neither zero data retention (ZDR) nor HIPAA readiness, and the profile data you send is retained according to standard policy until you delete the profile. HIPAA-enabled organizations can use user profiles, but protected health information (PHI) must not be included in the profile data.